**Worked Example: A Python Project with `/new-sdk-app`**

Suppose a developer uses the Agent SDK Development Plugin (`agent-sdk-dev`) from the `anthropics/claude-plugins-official` repository to start a Claude Agent SDK application:

```bash
/new-sdk-app customer-support-agent
```

The developer chooses Python and says they prefer pip. The command tells Claude to use the user's preferred package manager, so pip is used. Poetry is the other Python option it names, and npm, yarn and pnpm are the TypeScript options. Before creating the project directory or any file, Claude is to check whether it already exists.

Next comes the SDK. The command requires the latest versions, so Claude first looks the version up with WebSearch or directly on PyPI (npm serves that role for TypeScript). It also checks the official documentation for version-specific requirements, such as the Python version. Claude then installs the package and confirms the result:

```bash
pip install claude-agent-sdk
pip show claude-agent-sdk
```

Claude tells the developer which version was installed.

When Claude writes `main.py`, the command's code standard applies. The example must be functional, include proper error handling and use modern syntax and patterns compatible with the latest SDK version.

Once setup is complete and verified, the developer gets a getting-started guide. It links to the Python SDK reference at https://docs.claude.com/en/api/agent-sdk/python and the TypeScript SDK reference at https://docs.claude.com/en/api/agent-sdk/typescript. In the same guide, Claude explains the key concepts of system prompts, permissions, tools and MCP servers.